Finding a document from within Claude calls for `pandadoc_documents_list` or `pandadoc_documents_search`. Looking at one more closely is covered by four tools ending in `_get`: its status through `pandadoc_documents_status_get`, its details through `pandadoc_documents_details_get`, a summary through `pandadoc_documents_summary_get`, and its content through `pandadoc_documents_content_get`. All six are listed for the PandaDoc connector in the Claude Marketplace.